Consistency was the reason Anthropic gave for renaming several of Claude Code's tools. The tool once called View took the name Read, and LSTool was shortened to LS; these two are examples and not the complete list. The renaming happened in version 0.2.82, the release that also added support for `--disallowedTools`.